A team that wants everyone who clones its repository to get the same MCP server in Claude Code needs the server's start command committed with the code. Teammates clone to different locations, so the path to the server file is written relative. At each session start in the repository, Claude Code executes the command on that teammate's machine. The committed file is `.mcp.json`, and it is produced by adding the server at project scope from the repository's root folder:

```bash
claude mcp add --scope project rooms -- uvx --from "mcp[cli]==2.4.0" mcp run path/to/server.py
```